To make a Claude Design prototype easier to build from, put what you know into the design itself. If the team chose tabs instead of a sidebar, the explanation belongs in a note on the artboard, a place Claude Code can read. Labels matter for the same reason: Claude Code picks up the names you give artboards and components, so vague names are worth fixing before an engineer asks Claude to build.